**I manage a lot of systemd services and like to match our house style. What restart and shutdown settings does the Agent Proxy unit come with?**

The standard unit for the self-hosted Agent Proxy (public beta, for Claude Code self-hosted runners), saved as `/etc/systemd/system/agent-proxy.service`, uses the settings below. The account, `ExecStart` and `Environment` lines are omitted here.

```ini
[Unit]
Wants=network-online.target
After=network-online.target

[Service]
Type=simple
NoNewPrivileges=yes
KillMode=mixed
OOMPolicy=continue
TimeoutStopSec=30
Restart=on-failure
RestartSec=5
RestartPreventExitStatus=78
```

The service starts after `network-online.target`. It restarts on failure with a 5-second delay, except when the exit status is 78, which `RestartPreventExitStatus` excludes from restarts. The stop timeout is 30 seconds. The edits you're expected to make are elsewhere in the unit: the `claude` path in `ExecStart`, plus file paths or the port if yours differ.